A legal department or law firm planning to introduce Claude can expect three stages if it follows the pattern Anthropic reports for most successful rollouts in legal organizations. Groundwork for a pilot program comes first, a pilot with one focused practice group comes second, and expansion to the rest of the department or firm comes last. Anthropic presents this foundation, pilot and scale sequence in its recommended Claude Cowork adoption playbook and in the guide "Claude for the legal industry."